Replay Theater, a mod for Claude Code in anthropics/claude-code-playground, records a file edit at the moment the tool is called, using the `tool.call` hook and passing the call on with `next(e)`. Because recording happens at call time, the replay can contain edits that never took effect. An edit the user then denies still appears as a step, and so does an edit that fails.